Electrophoresis data in .csv form has two native allotropy parsers for conversion to Allotrope format, under the Vendor enum values `PERKIN_ELMER_LABCHIP` for PerkinElmer LabChip and `AGILENT_TAPESTATION` for Agilent TapeStation. Chromatography data (HPLC, LC) has three. Agilent ChemStation, `AGILENT_CHEMSTATION`, also uses .csv, whereas Thermo Fisher Chromeleon, `THERMO_FISHER_CHROMELEON`, and Waters Empower, `WATERS_EMPOWER`, use .xml. Both groups appear in the supported-instruments list of the instrument-data-to-allotrope skill in Anthropic's Bio-Research plugin.